A materials lab uses a Claude agent to plan experiments through repeated tool calls. The developer budgeted a fixed price per step, yet long planning runs cost far more than that estimate predicts.

Steps do not cost a fixed amount. By default, every turn of an agentic task resends the entire growing conversation: the system prompt, the tool definitions and every prior turn. A 40-turn task sends its first turn 40 times. Since later turns carry more history than earlier ones, task cost grows with roughly the square of the turn count.

For this reason, prompt caching is the lever to turn on before any other on the Claude Platform. With `cache_control` on the requests, the conversation is still resent, but each resend costs a tenth as much or less. The exact cache-read price differs by model.